**FSIG scope: auditability and operational control**

The Financial Services Interest Group (FSIG) of the Model Context Protocol (MCP) community lists auditability and operational control among its in-scope topics. Under this heading, the group identifies what a financial institution needs to know about an MCP tool call for two purposes: reviewing an action and investigating an incident.